**A colleague says disabling thinking always caps you at `high` effort. True for Claude Sonnet 5?**

No. That restriction belongs to Claude Opus 5 and Claude Haiku 5.5, where `"disabled"` returns a 400 error at `xhigh` or `max` effort. Claude Sonnet 5 simply turns thinking off when the Messages API request includes this, with no such condition attached:

```json
{"thinking": {"type": "disabled"}}
```

You do have to send it explicitly. With no `thinking` field, Sonnet 5 uses adaptive thinking, in which Claude determines whether and how much to think. The type it refuses is `"enabled"`, the deprecated extended thinking mode with a token budget, which comes back as a 400 error.